Tobias, a data engineer, works in Claude Code in his terminal with an MCP server that runs warehouse queries as MCP tasks. Each query takes under a minute, and he wants Claude to hold on for the answer before doing anything else. So far he has been typing reminders to wait.

The environment variable `CLAUDE_CODE_DISABLE_MCP_TASK_BACKGROUND` covers this. Set to `1`, it makes Claude wait for the result of an MCP task in an interactive terminal session. It requires Claude Code v2.1.304 or later.

```bash
export CLAUDE_CODE_DISABLE_MCP_TASK_BACKGROUND=1
claude
```

The wait has a limit that matters for his longer queries. While Claude Code's automatic backgrounding is on, it still moves the call to the background after two minutes by default, even with the variable set.